Skills over MCP, Anthropic's beta that lets an MCP server deliver skills alongside its tools, had two gaps tied to where Claude is used. As of the November 24, 2026 announcement, it was not yet on the web for the Enterprise plan. The Desktop app also doesn't support skills from connectors, although the beta does run in Claude Code in the Desktop app's Code tab.